Marcus's error handler treats every 403 the same way and prints "forbidden". He maintains deployment automation for an insurance broker, and when a call that adds a service account to a workspace fails, that one word tells the on-call engineer very little.

The Claude API puts a more specific code in the response body, at `error.details.error_code`. For the Add Workspace To Service Account endpoint, `POST /v1/organizations/service_accounts/{service_account_id}/workspaces`, the endpoint's listed code is `sandbox_egress_restricted`, which arrives with HTTP status 403.

Marcus updates the handler to read `error.details.error_code` and to log `sandbox_egress_restricted` by name when it appears. He keeps a fallback branch as well, because this endpoint, like any method of the API, can also return the general HTTP errors, and it returns 400 for archived workspaces.